Technical debt blocks new feature development, according to 82% of biotechnology organizations and 78% of financial services organizations. Both percentages are survey results from Protiviti, and both exceed the nearly 70% of organizations overall that named technical debt a primary inhibitor of their ability to innovate. Anthropic quotes the two industry figures in The Code Modernization Playbook when discussing rising technical debt and security risks.